Two teammates at a logistics startup want the same thing: each customer ticket handled with no memory of the one before. Both use the Claude Agent SDK, yet they need different solutions.

Hana's service keeps a single connection open and pushes ticket after ticket through it. That is streaming input mode, and history accumulates across prompts. Between tickets she sends `/clear`, the command that resets the conversation to an empty context. The earlier conversation remains on disk and can be reopened through the `resume` option with its session ID.

Marcus's script makes a separate one-shot call per ticket. He had planned to send `/clear` before each one, but that step is unnecessary. A fresh `query()` begins with empty context, so starting a new call for each ticket already gives him the clean start.